**Q: Our team runs Claude Code behind a company LLM gateway, and I'm seeing `API Error: 400 ... role 'system' must precede an 'assistant' message or end the array`. Whose system message is it complaining about?**

Most likely the gateway's. Claude Code handles a refusal of its own system messages by resending that text as user messages. When the error still reaches your screen, the refused message is one Claude Code can't remove. That usually means a proxy or LLM gateway sitting between Claude Code and the API inserted a system message of its own.

Your version matters here. Before v2.1.280, Claude Code didn't recognize this wording, so the error also showed up when Claude Code itself had sent the refused message, and every later turn failed the same way.